**`ant beta:worker poll` run locally: for experiments only**

`ant beta:worker poll`, started locally against a self-hosted Claude Managed Agents server, is meant for experiments and nothing else. The worker holds the environment key, and it runs the tools of every session in one process. It also skips cloning a session's repositories, silently: the session proceeds without them, and no error reaches your client. Anything beyond a local experiment calls for one container per session running `ant beta:worker run`.